The revised Claude 2.1 prompt, which opens the model's response with "Here is the most relevant sentence in the context:", also helped with single-sentence answers that were not out of place, Anthropic reported in December 2023. On the Yahoo/Viaweb example, a question answered by a line already present in Paul Graham's essay about Viaweb, the revised prompt achieved 90-95% accuracy.